**Checking what a plugin build produced**

After a Claude Code plugin command runs a build with `bash ${CLAUDE_PLUGIN_ROOT}/scripts/build.sh` (the variable resolves to the plugin directory), it can inspect the result in three ways. The lines below show the exit code, test that the output directory exists and count the files in it:

```bash
echo $?
test -d dist
find dist -type f | wc -l
```

With those results, the command reports the build status along with any validation failures. This sequence is the Output Validation pattern from the command-development reference of the plugin-dev plugin in anthropics/claude-plugins-official.